**Q: I cloned anthropics/cwc-workshops and poked around the eval-audit-and-sweep skill. I assume there's a ready-made sweep script in there that I run against my eval. Where is it?**

There isn't one. The eval-audit-and-sweep skill contains only guidance and example snippets, and it ships no runnable scripts because every eval framework is structured differently. Claude is expected to read your eval code, apply the principles in the skill's reference files, and write whatever glue code your specific codebase needs. The reference files do contain example code fragments, but the skill's step titled "Adapt, do not transplant" calls them "illustrations of the pattern, not drop-in scripts." Claude is told to reshape those fragments to fit your framework.